Leftover context from a finished task keeps going back to the model unless it is removed, and a new session may load material that nobody needs. Lydia Hallie's article on Claude Code efficiency, published August 14, 2026, pairs each problem with a command. To see what a fresh session has loaded, including MCP tool definitions and `CLAUDE.md`, and trim the excess, she advises running `/context` once. To stop an earlier task's context from being resent, which can lower token usage, she advises `/clear` between tasks.